An internal IT helpdesk assistant normally looks up tickets through a connected tool server before answering. On one request the lookup never happens, and the response simply stops.

This assistant's requests to the Claude API are governed by Inference hooks, and its tools use strict tool use, where `strict: true` makes Claude's inputs follow the tool's JSON Schema. A strict call might not match its schema or might name a client tool missing from the request. In requests that Inference hooks govern, the response can then stop with `schema_enforcement_failed` instead of running server tools or MCP tools.

The helpdesk code should check for that stop reason before expecting any results from server tools or MCP tools. When it sees `schema_enforcement_failed`, it should discard the response and run none of the tool calls it contains.